**An audit trail that outlasts the entry it describes**

An agent's note about build commands gets edited four times and is then deleted. The record of those changes doesn't disappear with the note, because Claude Managed Agents memory stores (beta) hold change history at the level of the store. Every mutation generates a snapshot that can't be altered afterward, and that snapshot is the property of the store. Such a snapshot is called a memory version, and its ID is recognizable by the prefix `memver_`. Versions have their own retention rules and might be deleted after 30 days.